The effort level is the first setting to change when a Claude customer support agent needs faster replies: lowering it speeds up responses. For an agent that started on Claude Opus 5.6, this adjustment comes before any change of model. If retrieval-augmented generation (RAG), tool use or long prompts still leave replies too slow after effort has been lowered, the next step is to try Claude Haiku 5.5.